Founders looking for credits to build on Claude models can get them through a program that also provides community and resources meant to support growth. Anthropic points to this offering on its Problem Solvers page, which features founders already building on Claude. Its name is the Claude Startups Program.